SignNow's listing on the Claude marketplace presents the plugin as suited to handling contracts, agreements or approvals. It claims that users get documents signed faster without switching between tools. According to the listing, Claude handles the SignNow actions itself, so that users can focus on their work instead of chasing signatures.